**Known and unknown links in files a Claude Code restore skipped**

A link you don't remember creating deserves inspection before you rely on what the path contains. A link of your own, for example one set up through pnpm or a dotfile manager, is simpler: undo the change by editing the file by hand or by asking Claude to reverse its edits. This applies to paths that are, or pass through, a link and were left untouched when Claude Code's `/rewind` reported `Restored the code, but skipped N files`.